**Q: I don't fully trust a number until I've looked at the tissue. Does the Owkin integration in Claude only return features, or can I see the slide?**

You can see it. With the Owkin connector, Claude retrieves whole-slide images right in the chat interface, which helps you build confidence in what Owkin's Pathology Explorer model reports. You can combine a search and a display request in one message, for example:

```
Find the slide the most enriched in eosinophils from cohort TCGA_BRCA and plot it.
```

Here TCGA_BRCA is one of the available TCGA cohorts, and eosinophils are one of the six cell types that Pathology Explorer detects on H&E slides.